**Q: Honestly, can I skip the test questions after setting up the Claude Academy MCP chatbot? It feels like busywork.**

Skipping them is a poor trade. Claude Academy advises matching how carefully you verify something to the cost of being wrong. In the Model Context Protocol (MCP) chatbot project from "Building with the Claude API", a broken setup undermines every later lesson built on top of it, while checking costs only two questions. The first is "what's 1+1?", where an answer of 2 proves that the API key, dependencies and chat loop work. The second is something like "what do the documents say?", whose reply comes from the model alone because the document tools have not been built yet.